A build engineer at a visual-effects house has accumulated scripts that patch over gaps in Claude Code. She wonders how often to clear out the old ones.

Anthropic says that skills (on-demand instructions) and hooks (event-triggered scripts) built to compensate for limitations become overhead once those limitations are gone, whether the gap was in a model's reasoning or in Claude Code's own tooling. Its May 14, 2026 article on large codebases gives an example: a hook that intercepted file writes to enforce `p4 edit` in a Perforce codebase became redundant when Claude Code added native Perforce mode.

For timing, Anthropic advises a meaningful configuration review every three to six months. It also considers one worthwhile whenever performance seems to have plateaued after major model releases. She can put a recurring review on her calendar and check each workaround against what Claude Code now does natively.